**Why a skill shows `&lt;` and `&gt;` in Claude Code**

Text such as `&lt;branch&gt;` in a skill's displayed wording comes from angle brackets in the skill's frontmatter, the YAML metadata in `SKILL.md`. The author typed `<branch>`, and Claude Code rendered the less-than sign as `&lt;` and the greater-than sign as `&gt;`. Two frontmatter fields get this treatment: `description` and `when_to_use`.

```yaml
when_to_use: The user asks to review <branch>
```

That line displays as `The user asks to review &lt;branch&gt;`, so the placeholder does not appear as typed.